An operations analyst at a property management firm, Dele, is designing a spreadsheet of the company's Claude Managed Agents deployments and needs to know which columns Terraform can fill for each one.

The Anthropic Terraform provider's `anthropic_beta_deployments` data source returns deployments in a list called `items`. Each entry has seventeen read-only attributes: `agent`, `archived_at`, `async_tools`, `budget`, `created_at`, `description`, `environment_id`, `id`, `initial_events`, `metadata`, `name`, `paused_reason`, `resources`, `schedule`, `status`, `updated_at` and `vault_ids`. Some are plain strings, such as `id` (the unique identifier) and `name` (the human-readable name), while others, such as `agent` and `budget`, hold nested attributes.

```hcl
data "anthropic_beta_deployments" "all" {}

output "rows" {
  value = [for d in data.anthropic_beta_deployments.all.items : {
    id         = d.id
    name       = d.name
    status     = d.status
    updated_at = d.updated_at
  }]
}
```